Five areas divide the work of managing Railway from Claude Code: setting up projects and services; deploying code while streaming build logs; configuring environments and variables, template syntax included; monitoring operations with metrics and log queries; and reaching Railway's API and documentation directly. Each area corresponds to one of the five reference modules in the Railway plugin.